# Glossary: the four extras of self-hosted Claude Managed Agents

Running Claude Managed Agents on your own server, instead of on Anthropic's hosted service, adds four optional features. The hosted service has none of them.

**Agent tokens.** An agent token is a signed, short-lived token that travels with an agent's MCP calls. Whatever receives the call can check the token and verify which agent is calling. The feature fits a case such as one MCP server shared by a billing agent and a support agent, where the MCP server has to tell the two apart.

**Choice of inference provider.** The inference provider is the destination of the server's model calls. It can be the Claude API, a cloud provider, or a model gateway of your own.

**Secret manager.** Vault credentials hold secrets, and the server keeps those secrets in its database unless you connect your own secret manager. After you connect one, the secrets of new vault credentials are stored there. One behavior needs attention: when you archive or delete a credential and the removal fails in the secret manager, your request still succeeds. The evidence is a failed removal in the server's log, recorded with the credential's ID, and deleting the remaining secret is then your job.

**Single sign-on.** With this feature, the server accepts tokens issued by your OpenID Connect identity provider and assigns roles according to group. Enabling it doesn't retire the server API key, which goes on working.

Two entries involve tokens, and they point in opposite directions. Single sign-on tokens come into the server from your identity provider. Agent tokens go out with MCP calls and identify the agent.